For a crossword-hint service in Go, a developer wrote a helper that builds a Claude client for one tracing setting and then wondered how to apply a second one. Nesting helpers or building the client twice seemed clumsy.

The Anthropic Go SDK accepts several OpenTelemetry client options in a single constructor call, so no layering is needed. This call sets two things for the client it returns:

```go
client := anthropic.NewClient(
    option.WithTracerProvider(provider),
    option.WithOpenTelemetryTracesContentMode(option.OpenTelemetryContentModeContent),
)
```

`option.WithTracerProvider(provider)` supplies the tracer provider, the OpenTelemetry object that creates spans. `option.WithOpenTelemetryTracesContentMode` sets the traces content mode, here to the value `option.OpenTelemetryContentModeContent`. The crossword service then makes its hint requests through this one client. One more step sits outside the constructor: OpenTelemetry for Go registers no propagator by default, so `otel.SetTextMapPropagator(propagation.TraceContext{})` is what allows Claude API spans to join the trace.